The `ExpiresAt` field reports when a Claude Files API file expires. In the Claude API Go SDK it is a `time.Time`, and for a file with no expiry it holds the zero value. Send requests through `client.Files` with no beta header, which needs SDK 1.65.0 or later. Requests that still carry the older `files-api-2025-04-14` header get the expiry value back only when one is set.

```go
meta, err := client.Files.Upload(ctx, anthropic.FileUploadParams{
    File: anthropic.File(f, "upload_me.txt", "text/plain"),
})
fmt.Println(meta.ExpiresAt) // zero time.Time: no expiry was set
```